**Q: Before Claude writes our AI impact assessment with the claude-for-legal plugin, it talks through the system with me rather than sending a questionnaire, right? What will it ask?**

That's right. Step 2 of the `aia-generation` skill in Anthropic's `ai-governance-legal` plugin is an intake held before anything is written, and it is conversational, not a form to send out. On the system itself, expect to be asked what the AI does, described in plain language rather than marketing copy. You will also be asked which model or vendor powers it and whether it is fine-tuned or off-the-shelf. Another question covers the output: generated text, a score, a classification, a recommendation or an action.